**Starting a Managed Agents session through Amazon Bedrock**

To start a new Managed Agents session on Amazon Bedrock, send a JSON body by HTTP POST to the regional Bedrock host. In Anthropic's example, the request declares its content type as `application/json`, sets `anthropic-version` to `2026-10-21`, and names the beta with `anthropic-beta: managed-agents-2026-04-01`. The host is `bedrock.$AWS_REGION.amazonaws.com`, with your Region in place of the variable, and the path is `/anthropic/v1/sessions`. This beta operation is named Create Session, and its full address is:

```
POST https://bedrock.$AWS_REGION.amazonaws.com/anthropic/v1/sessions
```